**Q: I saw something called "Airwallex Developer" in the Claude marketplace. What is it?**

Airwallex Developer is a connector listed in the Claude marketplace for developers who want to integrate with the Airwallex Platform using Claude. Technically it is a Model Context Protocol (MCP) server, which means it supplies a set of tools that Claude can call during a conversation. The listing's tagline reads "Integrate with the Airwallex Platform using Claude," and it offers an "Add to Claude" button. The server is aimed at integration work, bringing Airwallex documentation, API references and sandbox testing tools into Claude.